**Design note: why the session memory prompt analyzes before it summarizes**

*Context.* The Claude Cookbook's session memory compaction recipe (January 2026, Python, `claude-sonnet-4-6`) avoids the reactive pattern of waiting for a full context, which interrupts users abruptly. It builds session memory, a summary of the conversation, in the background so that compaction is instant when required. A constant named `SESSION_MEMORY_PROMPT` governs what that summary holds.

*Decision 1: write for the assistant.* The prompt opens as follows:

```text
Compress the conversation into a structured summary
that preserves all information needed to continue work seamlessly. Optimize for the assistant's
ability to continue working, not human readability.
```

The summary is therefore judged by whether the assistant can resume the work from it.

*Decision 2: analyze first.* Before producing the summary, Claude is told to examine the transcript inside `<think>...</think>` tags. Six points are covered: the user's original request in its exact phrasing; the actions that succeeded and those that failed, with reasons; any correction or redirection from the user; the work active at the end; tasks still incomplete or pending; and the specific details, such as IDs, paths, values and names, that must survive compression.

*Decision 3: separate the analysis from the result.* A helper removes the tagged blocks:

```python
def remove_thinking_blocks(text: str) -> tuple[str, str]:
    import re

    matches = re.findall(r"<think>.*?</think>", text, flags=re.DOTALL)
    cleaned = re.sub(r"<think>.*?</think>\s*", "", text, flags=re.DOTALL).strip()
    return cleaned, "".join(matches)
```

The function returns two strings: the cleaned text first, then the removed blocks joined together.